**I figured the clinical-trial-protocol skill would schedule a full physical exam and a height measurement at every visit. Is that how its Schedule of Activities works?**

No. In the Schedule of Activities, the procedures-by-visit table produced by Anthropic's clinical-trial-protocol skill (anthropics/healthcare), the physical exam is complete at the baseline and final visits and directed at interim visits. Height is taken at screening only.

The skill gives similar detail for other rows. Performance status uses the ECOG or Karnofsky scales, listed as "ECOG/Karnofsky". Pregnancy testing for women of childbearing potential (WOCBP) is done on serum at screening and on urine at visits. Disease assessment imaging is CT/MRI/PET per RECIST, the Response Evaluation Criteria in Solid Tumors.